A furniture shop owner has already sorted out which staff members can open which folders and accounts, and he wonders whether bringing in an AI assistant means setting all of that up again. With Claude for Small Business, Anthropic's set of connectors and ready-to-run workflows, existing software permissions hold. Anthropic's example is direct: if an employee can't see something in Intuit QuickBooks or Google Drive today, they can't see it through Claude. A floor assistant with no access to the shop's books in QuickBooks therefore gains none by asking Claude. On a related point, Anthropic states that by default it doesn't train on business data on Team and Enterprise plans. That statement names those two plans, and Anthropic points to its Trust Center for full details.